Version 5.2 of Claude Fable and Claude Mythos is priced, in USD per million tokens (MTok), at $8 for base input, $10 for 5-minute cache writes, $16 for 1-hour cache writes, $0.20 for cache hits and $40 for output. Claude Mythos 5.2 has limited availability. Each of the five rates is lower than the matching rate on Claude Fable 5.1, Claude Mythos 5.1, Claude Fable 5 and Claude Mythos 5, which charge $10 for input and $50 for output.